`shared.q1` through `shared.q3` are the keys under which Anthropic's `k12-lesson-plan-creation` skill (repository anthropics/k12-teacher-skills) registers a social studies lesson's 2–3 guided analysis questions in `lesson.json`. Each entry has this form:

```
{student: <question>}
```

Every question must name its target as "Source A", "Source B" or "both sources". The reason given is that a student with two sources in hand can't act on "this source".